A developer wording a page might prefer "sign up" to "sign in", or "continue" to "log in". Each of those verbs has a matching listed phrase: "Sign up with Claude", "Sign in with Claude", "Continue with Claude" and "Log in with Claude". Any one may be used, and all four label the same control, the Claude sign-in button. That button is offered under Claude Platform OAuth, prerelease software with Beta Service status that might not fit production use.